# Questions and Answers: S3 Mounts and Copies in Managed Agents on Amazon Bedrock

A Managed Agents session on Amazon Bedrock (beta API) can have `s3_mount` and `s3_object` entries, each with a `mount_path`. Problems with them surface as `session.error` events, told apart by `error.type`.

**Which error appears when a bucket or object is missing?**
The type is `s3_not_found_error`. It covers a mount whose bucket does not exist and a copy whose object does not exist.

**What if a mount fails for a reason that has no dedicated error type?**
The session reports `s3_mount_error`. The same type can also be sent when the sandbox is not ready in time, and its `path` is then null.

**Is there an equivalent for copies?**
Yes. `s3_copy_error` is used when a copy fails and no more specific type explains why. An object larger than the `s3_object` size limits is one example.

**Can sandbox tools keep running after these three errors?**
No. After `s3_not_found_error`, `s3_mount_error` or `s3_copy_error`, no tool runs in the sandbox until it has started successfully.

**What makes a path conflict?**
`mount_path_conflict_error` is raised when an entry's `mount_path` is at, above, or under a mount the sandbox already holds. If the sandbox holds a mount at `/data/reports`, then `/data/reports` is at it, `/data` is above it, and `/data/reports/q1` is under it.

**Is there an exception?**
An `s3_object` located under storage kept for this session alone, such as AgentCore session storage, is not treated as a conflict.

**Will a retry resolve a conflict?**
It will not. The `retry_status` of `mount_path_conflict_error` is always `exhausted`. Either create a new session that uses a different path or change the sandbox.